Thirty-six results with nothing tying them to their problems is what an unlabeled batch returns, according to Anthropic's math-olympiad skill in anthropics/claude-plugins-official. Since the problems in one Workflow run in parallel, the skill relies on a label rather than on the order of results. The fix is to put the problem ID into a label on each `agent()` call, as in this example with the ID P3:

```
label: "P3:solver:2"
```

The option that carries this value is `opts.label`.